A Claude Managed Agents coding session on Claude Opus 5.6 that runs for one hour, with 50,000 input tokens and 15,000 output tokens, costs $0.58 USD at Anthropic's rates. Input accounts for $0.20 at $4 per million tokens, output for $0.30 at $20 per million, and runtime for $0.08. If 40,000 input tokens are prompt cache reads, they cost $0.008 at 0.05x the Claude Opus 5.6 input rate, the remaining 10,000 cost $0.04, and the total becomes $0.428 USD. Cache read prices differ by model.